**Q: I put our hook in the Claude Code managed settings on every device running Claude Desktop on 3P. Our Code sessions also get settings from a Claude apps gateway. I assumed the device file covers everything. Does it?**

No, that setup needs one more step. When Code sessions in Claude Desktop on 3P get server-managed settings or a Claude apps gateway's `code` settings, the sessions follow those settings by default. You therefore have to add your managed hooks to those settings too, in addition to the `hooks` key of the Claude Code managed settings on each device. In your case, put the same hooks in the gateway's `code` settings. An organization using server-managed settings does the same thing there.